**Excluding the default allowlist from a Claude Code cloud environment**

To keep Claude Code cloud sessions at **Limited** network access on your **Allowed domains** list without the default allowlist, clear the **Allow package managers** checkbox. Leaving it checked gives sessions both sets of hosts. Traffic with its own path, such as the GitHub proxy, isn't governed by this allowlist. Take care in a shared environment: sessions there can lose MCP connectors once the box is cleared, and ticking it again may not restore them. An Owner keeps a connector by adding its server URL's host to **Allowed domains**.